**Q: What JSON does a `PermissionDenied` hook get in Claude Code?**

When the auto mode classifier denies a tool call, the hook receives the common input fields plus four of its own: `tool_name`, `tool_input`, `tool_use_id`, and `reason`, which holds the denial reason. If the denied tool comes from an MCP server, the payload includes the `mcp_server` object too. Command hooks read this JSON from stdin, and HTTP hooks get it as the POST request body. A denied Bash cleanup command produces input like this:

```json
{
  "session_id": "abc123",
  "transcript_path": "/Users/.../.claude/projects/.../00893aaf-19fa-41d2-8238-13269b9b3ca0.jsonl",
  "cwd": "/Users/...",
  "permission_mode": "auto",
  "hook_event_name": "PermissionDenied",
  "tool_name": "Bash",
  "tool_input": {
    "command": "rm -rf /tmp/build",
    "description": "Clean build directory"
  },
  "tool_use_id": "toolu_01ABC123...",
  "reason": "[Irreversible Local Destruction]"
}
```